**Q: Am I right to worry that a writable memory store in Claude Managed Agents is risky when the agent handles untrusted input?**

Yes. When a memory store is attached with `read_write` access and the agent is exposed to untrusted input, prompt injection can poison the memory. Because stores persist across sessions, the poisoned content affects future sessions too. Use `read_only` access for reference material, and set it explicitly, since `read_write` is the default.

For managing stores, you can retrieve, update, list, archive or delete them. Archiving is one-way and makes the store read-only.